While prototyping a recipe assistant on Claude Managed Agents, a developer pastes a stream URL into a terminal to watch text arrive as the model writes it. The URL ends in `event_deltas[]=agent.message` and is unquoted, and the command does not behave as intended.

The parameter is the right one: `event_deltas[]` opts a stream connection in to live previews, the incremental view of assistant text. The trouble is the brackets, because bare `[]` is a glob pattern in a shell.

There are two fixes. The first is to put the URL in quotes, shown here for its path and query:

```
"/v1/sessions/{id}/events/stream?event_deltas[]=agent.message"
```

The second is to percent-encode the brackets as `%5B%5D`:

```
/v1/sessions/{id}/events/stream?event_deltas%5B%5D=agent.message
```

Either form works for the session-level stream and for a thread's stream at `/v1/sessions/{sid}/threads/{tid}/stream`.